**Q: My runbook says to verify the encryption key first and attach it afterward. We're on Claude Platform on AWS now. Does that order still hold?**

The first step doesn't exist there. Claude Platform on AWS has no **Verify** step for customer-managed encryption keys (CMEK), so any problem with the key surfaces when you attach it to a workspace.

Replace that runbook step with a check of your own. The key must be enabled and single-Region, and it must be in the same AWS account and region as the workspace. The principal you're signed in as needs three permissions on the key:

- `kms:DescribeKey`
- `kms:Encrypt`
- `kms:Decrypt`

A key in the wrong state or location, or a principal missing these permissions, makes the attach fail.